**Where do I set a group's spend limit?**

*Claude Enterprise. Looked on the Groups page for a spending cap and can't find it. Steps?*

Group spend limits are managed in Organization settings > Usage. You need to be an Owner, a Primary Owner, or hold a custom role with the Billing permission set to "Can manage."

1. Select the "By group/tier" tab.
2. Find the group, click the menu button to its right, and choose "Edit limit."
3. Select either "No member limit" or "Member limit" and enter an amount.
4. Click "Save."

The limit is a per-user monthly amount that applies to all members of the group. Anyone who also has an individual spend limit is governed by that individual limit instead.